**Which embedding model pairs with Claude in the Cookbook's LlamaIndex RAG example**

A retrieval-augmented generation (RAG) pipeline on LlamaIndex is configured with an embedding model as well as an LLM. For the embedding side, the Python notebook "RAG pipeline with LlamaIndex", published in the Claude Cookbook on March 1, 2024, turns to Hugging Face while keeping Claude Opus 5.5 as the LLM:

```python
from llama_index.embeddings.huggingface import HuggingFaceEmbedding
from llama_index.llms.anthropic import Anthropic

llm = Anthropic(model="claude-opus-5-5")
embed_model = HuggingFaceEmbedding(model_name="BAAI/bge-base-en-v1.5")
```

The model chosen is `BAAI/bge-base-en-v1.5`, loaded through the LlamaIndex class `HuggingFaceEmbedding`.